`DROP DATABASE IF EXISTS ${POSTGRES_DB}_restored` opens the Docker Compose command that test-loads a self-hosted Claude Managed Agents backup. Because the command clears any earlier test database itself, retrying after an error only takes fixing the cause and running the same command again.

Kubernetes has no such built-in reset. There, once the cause is fixed, you remove the test database by hand, and then you create it and load the backup again:

```sql
DROP DATABASE <database>_restored;
```